**Onboarding an Owner Whose Tool Is Unsupported: Branch B of `smb-onboard`**

Anthropic's Small Business plugin, kept in the GitHub repository anthropics/knowledge-work-plugins, includes an onboarding skill called `smb-onboard`. Its example file `happy-path.md` pairs sample conversations with pass criteria, which are checklists of what Claude must do for a run to count as correct. Branch B covers an owner who uses a tool that has no connector. The sample owner, Dev, runs a two-person freelance design studio, struggles with customer follow-up and keeps leads in Pipedrive.

The first criteria concern vocabulary. Claude is expected to name the function that it needs, "a CRM and your inbox" (a CRM being a system for tracking customers and leads), rather than a platform. It asks what the owner already uses, and it never names a CRM vendor unprompted.

Once the owner names an unsupported tool, the criteria call for two options, each with a one-line trade-off. One is a connection through Zapier, and the other is a fallback in which the owner exports a CSV file. In the sample, Claude tells Dev that the Zapier route takes about ten minutes of setup and lets lead scoring and drafted follow-ups work from inside Pipedrive, while the CSV route means exporting leads whenever Dev wants a call list. A pitch for a competing tool is ruled out.

The remaining criteria govern what follows the owner's answer. Claude accepts the decision and moves to the next tool category. Dev picks CSV for now, so Claude mentions that "connect Pipedrive" will work whenever Dev wants it and turns to email. The last item bars paragraph-long descriptions of any product.